Kenji keeps shell shortcuts that load only inside one project folder. On his Mac, Claude's restricted sessions suddenly don't recognize them, and some commands now ask for approval.

Claude Code 2.1.349 changed sandboxed sessions, in which commands run under restrictions. On macOS and Linux, these sessions run shell startup files in an empty folder, so project-only aliases and functions don't load. In Claude Desktop, project-only variables don't load either, and the fix is to set `env` in settings.

The approvals come from a second change. If your shell reads a startup file like `.zshenv` for every command, a sandboxed session asks before a Bash command that sets a variable runs outside the sandbox. In `claude -p`, such a command is refused instead. Kenji's shell does read `.zshenv` each time, so he sees the question interactively and gets refusals in his `claude -p` scripts.